A board-game shop's assistant looks up release news online, and its developer has wrapped it in home-made code that counts lookups and discards unwanted sites afterward. The web search tool in Claude's Messages API already has settings for those jobs.

Next to `type` and `"name": "web_search"`, the tool entry accepts these optional fields. `max_uses` caps the searches in a turn. Either `allowed_domains` or `blocked_domains` controls the sites, and sending both returns a 400 error. `user_location` localizes results. `allowed_callers`, accepted by every version, chooses between direct searches and searches run from code execution.

```json
{
  "type": "web_search_20250305",
  "name": "web_search",
  "max_uses": 5,
  "blocked_domains": ["untrustedsource.com"],
  "user_location": {"type": "approximate", "country": "US"}
}
```

One further field depends on the version. `response_inclusion`, which governs whether nested search blocks appear in the response, is accepted only by `web_search_20260318` and later.